**Slack status and out-of-office replies with Claude Tag coverage**

A Slack status or out-of-office reply, if you set one, is the place to direct people to your own Claude Tag channel while you're away. That channel is the one you created for yourself and Claude, where you pinned a handoff message before leaving. Teammates who follow the pointer can tag `@Claude` there and learn where a piece of work stands or who owns it.